A student working on a course project sees a faint line where Claude Code's test command should have run: `Not run · auto mode's check had no usable answer`. He assumes the command was judged dangerous and searches for a place to approve it, but finds no entry.

In Claude Code's auto mode, a classifier reviews tool calls instead of prompting the user. This dim row, or a classifier error such as `Auto mode could not evaluate this action`, means that Claude Code blocked the call without a verdict from the classifier. It differs from a `Blocked by auto mode` line, which otherwise means the call was judged unsafe.

An action without a verdict has no row on the **Recently blocked** tab of `/permissions`, so it can't be approved there. For a `Not run` row, he presses `Ctrl+O` to read the full message.